A bicycle-repair chatbot handles three kinds of traffic: quick questions about shop hours, tricky gear-noise diagnoses and customer photos of worn parts. Its design notes from late February 2025 show the team rethinking its model setup in a single day, and a new engineer wonders what prompted it.

The Claude API release of February 24, 2025 touched all three cases. Claude Sonnet 3.7 launched as one model that could produce near-instant responses or show its extended thinking step by step, so it could serve both the quick questions and the diagnoses. Claude Haiku 3.5 gained vision support, which enabled it to analyze images such as the part photos.

The same release included a token-efficient tool use implementation that improved overall performance when using tools with Claude, relevant to the bot's parts-lookup tool.